Cosmos by Harness, a software factory platform in the Claude Marketplace, runs its agents on events. Its listing gives two examples of what wakes an agent: a ticket being assigned and a pull request opening. Once awake, the agent does the work. The customer's engineers are brought in only at checkpoints, and it is the customer who sets those checkpoints.